**A thinking block appeared, but my request never asked for one**

*Upgraded a script from an older model to Claude Opus 5.6. It has no `thinking` argument anywhere, yet my Python stream now shows a thinking block. Did something get switched on for my account?*

What you see is the model's default. On Opus 5 and later and Sonnet 5 and later, a Claude API request that omits `thinking` runs with adaptive thinking, exactly as if it had passed `thinking: {type: "adaptive"}`. This call therefore uses adaptive thinking:

```python
with client.messages.stream(
    model="claude-opus-5-6",
    max_tokens=64000,
    messages=[{"role": "user", "content": "Compare two sorting methods"}]
) as stream:
    for event in stream:
        print(event.type)
```

On Claude Opus 5.6, Claude Opus 5.5 and Claude Sonnet 5.6 you cannot opt out, because sending `disabled` produces a 400 error. Write the stream handler to expect thinking blocks as well as text.